Claude Code can spawn multiple Claude Code agents that work simultaneously on different parts of one task. A lead agent is in charge: it coordinates the work, assigns the subtasks, and merges the results. Background agents are a separate option for a different need. They let you run several full sessions in parallel and watch all of them from a single screen.